`settings.instructions` is a read-only string in the `anthropic_beta_claude_tag_slack_workspace` data source of the Anthropic Terraform provider. It holds instructions for Claude. Instructions add up instead of overriding one another: the text of every settings level that sets it is joined, with the broadest level first.

```hcl
data "anthropic_beta_claude_tag_slack_workspace" "main" {
  id                = var.workspace_id
  include_inherited = true
}

output "instructions" {
  value = data.anthropic_beta_claude_tag_slack_workspace.main.settings.instructions
}
```